**Q: If my tau2-bench sweep gets cut off partway, do I have to start over and pay for everything again?**

Not with a runner built the way the eval-audit-and-sweep skill requires. Because the Bash tool has a hard 10-minute timeout even on background tasks, this skill from Anthropic's "Picking the Right Model" workshop says the sweep runner must be resumable, so you simply relaunch it if the timeout fires. A cell, meaning one model, thinking and effort combination, counts as "done" only when its results file contains the expected number of simulations. A relaunch therefore skips finished cells, reruns partial ones and picks up where it left off without re-paying for completed work.